**curl example for List Workspace Rate Limits**

List Workspace Rate Limits can be called on the Claude API with the curl command below. `$WORKSPACE_ID` holds the ID of the workspace, and `$ANTHROPIC_API_KEY` is sent as a bearer token in the `Authorization` header. The `anthropic-version` header, set here to `2026-10-21`, is optional for this endpoint.

```bash
curl https://api.anthropic.com/v1/organizations/workspaces/$WORKSPACE_ID/rate_limits \
    -H 'anthropic-version: 2026-10-21' \
    -H "Authorization: Bearer $ANTHROPIC_API_KEY"
```